Readers without a finance background will tune out text that sounds like an SEC filing, and the S&P Global plugin's tear-sheet skill says the Capital IQ (CIQ) company summary sounds that way. Its instruction is blunt: "Do not paste the CIQ company summary." Claude is to write 3-5 plain-language sentences in its place, explaining the company's activity, customers, way of making money, places of operation and distinguishing traits. This rewrite forms the Company Overview, which the Sales / Business Development tear sheet reference ranks as its most important component.